**I tend to work in a narrow terminal window. What does Replay Theater do if there's nowhere to put its pane?**

It falls back to the band above the prompt, the area that Claude Code mods call `AbovePrompt`. If the terminal can't place a pane, Replay Theater draws the replay of Claude's edits in that band instead.

Be aware that this fallback is untested. The authors of the mod, which is shared in Anthropic's claude-code-playground repository, tried terminals of 80 and 120 columns, and the pane was placed at both widths, so the band version never came into play. Normally the pane sits inline above the prompt, or docks to the right in the fullscreen layout.